A plain truthiness check is the wrong test for whether to continue a refused Claude response. It would treat a missing value like `false` and skip a retry that should be attempted, and certain cloud platforms can leave the value out. Python code using the fallback credit beta (`fallback-credit-2026-07-01`), which prices a retry on another model at cache read rates, compares explicitly:

```python
details = response.stop_details
should_continue = details.fallback_has_prefill_claim is not False
```

Continuation with the credit token goes ahead unless the refusal's `fallback_has_prefill_claim` flag is exactly `false`.